Onboarding a new hire, the lead of a construction-estimating product gets a fair question: if the AI estimator's instructions need revising, does that change go into the Java service that handles contractors' requests, or somewhere else?

Claude Managed Agents splits the work into two planes. The control plane covers creating and updating, and it belongs to the Anthropic `ant` CLI: agents and environments are defined as version-controlled files and synced with `ant apply`. The data plane covers sessions that use the stored agent ID, and it belongs to the team's own code.

So the revised instructions go into the agent's definition file and reach the platform through the CLI. The Java service calls `client.beta().sessions().create` in the SDK's beta namespace, passing the ID it has saved. If the team ever has to provision from Java instead, that create call still runs in setup and never per request.